A teacher of an evening coding class is writing one exercise, a shipping-cost calculator in which Claude reasons within a set token allowance. Students have accounts in different places, so the model has to be listed for that setting wherever they log in.

Claude Haiku 4.5 is the only model that qualifies. It appears as available for extended thinking through the Messages API on the Claude API, both Amazon Bedrock offerings, Claude Platform on AWS, both Google Cloud versions and both Microsoft Foundry hosting options. Claude Opus 4.5, by contrast, isn't listed on Microsoft Foundry hosted on Azure.

The Claude API version in Python:

```python
client = anthropic.Anthropic()

response = client.messages.create(
    model="claude-haiku-4-5",
    max_tokens=16000,
    thinking={"type": "enabled", "budget_tokens": 10000},
    messages=[{"role": "user", "content": "Is one 9 kg parcel cheaper than three 3 kg parcels?"}],
)
```

The handout should note that extended thinking is a legacy, deprecated feature.